**Muting PR Steward everywhere, and why unmute may not work**

If you comment `@claude steward unmute` on a GitHub pull request and Claude Code's PR Steward agent remains muted, a personal claude.ai setting can be the cause. That setting mutes PR Steward across all pull requests you open, from its next start onward, and the unmute comment doesn't override it. It's hidden while the **Off** option is selected. In **Settings > Code**, under **PR Steward**, the switch is labeled **Mute Steward's progress comments**.